**The `Backdrop` hook runs for every mod's backdrop**

A `ui.render` hook for `{ component: 'Backdrop' }` draws the backdrop behind the conversation in the Desktop app's Code tab. Claude Code runs it for any mod's backdrop, and another mod can choose the same scene name. The hook tests `e.props.plugin` and `e.props.scene` together and calls `next(e)` on a mismatch. This JavaScript uses the form for Claude Code v2.1.323 or later.

```javascript
on('ui.render', { component: 'Backdrop' }, async ($, e, next) => {
  if (e.props.plugin !== $.plugin.name || e.props.scene !== 'night-sky') return next(e)
  const { Box, Text } = $.ui.resolve(e)
  return Box({ backgroundColor: 'blue', children: [Text({ children: ['Night sky'] })] })
})
```